# `retained_by_idp_connection_ids` (Claude Compliance API)

`retained_by_idp_connection_ids` is an optional array of strings on the `scim_user_deleted` activity returned by `GET /v1/compliance/activities`. It lists the identity provider connections whose SCIM provisioning directories still list the deleted user. The array is empty or absent unless the boolean `retained_by_another_directory` on the same activity is `true`. An excerpt with other fields omitted and the ID shortened:

```json
{
  "type": "scim_user_deleted",
  "retained_by_another_directory": true,
  "retained_by_idp_connection_ids": ["idpc_01Ab..."]
}
```